A freelancer marketplace bot attaches portfolio files to bids on many different sites. The prototype takes whatever path Claude supplies and hands it straight to the browser.

That shortcut is dangerous with `file_upload`, the optional, default-off operation in Claude's browser use tool (`browser_toolset_20260801`) that sets files on a file input. Claude writes those paths while reading untrusted pages. Without restrictions, a malicious page could direct the upload of any file the executor (the code running browser calls) can read, and send it to a site the page controls.

Two conditions should hold before the developer enables the member. First, the executor resolves every path, following symlinks and `..` segments, so the check applies to the file's real location. Second, it accepts nothing outside a dedicated, allowlisted upload directory containing only files meant for the task, which here means the portfolio pieces for the bid.